`server.autoscaling.enabled` and `server.replicas` are the Helm values used to start autoscaled self-hosted Claude Managed Agents servers on Kubernetes after they were stopped. Add these options to the server's usual `helm upgrade` command:

```bash
--set server.autoscaling.enabled=false --set server.replicas=2
```

Keep the options in place if that run fails and you retry. Once the servers are ready, run the command again without them, which re-enables autoscaling and briefly drops the server count to one.